A shipbuilder on Claude Enterprise wants an internal page showing permission groups, custom roles and spending caps. The developer, used to Claude Console projects, files a ticket requesting an `sk-ant-admin` key.

That is the wrong credential. Current Anthropic SDK releases include these Claude Enterprise endpoints under `client.beta.organization`: the Claude Enterprise Analytics API (`.analytics`), role-based access control groups and roles (`.rbac_groups`, `.rbac_roles`) and spend limits (`.spend_limits`). Claude Enterprise organizations call them with a scoped key, which the primary owner creates in claude.ai with scopes matching the endpoints. Reading custom roles uses `read:members`. The ticket should go to the primary owner and list the needed scopes.

An admin credential applies only in a narrow case. Through an early-access preview, some Console organizations can use theirs to set, read, list and delete spend limits on their organization and workspaces.